The `/stop` route under an environment's work path implements StopWork in Claude Managed Agents (beta). It stops a work item that has been claimed in a self-hosted environment (`type: "self_hosted"`). The path takes two IDs, one for the environment and one for the work item, and the call authenticates with `x-api-key`. Python and TypeScript code reaches the same operation through `client.beta.environments.work.stop`.

```
POST /v1/environments/{environment_id}/work/{work_id}/stop
x-api-key: <key>
anthropic-version: 2026-10-21
anthropic-beta: managed-agents-2026-04-01
```